**Questions and answers about Vital Care Finder**

*What is it, and where is it found?*
Vital Care Finder is a plugin that helps people locate primary and specialist care. It appears in the Claude marketplace at claude.com/marketplace/plugins/vital-care-finder, where the page carries an "Add to Claude" link.

*Which country does it cover?*
It finds and compares doctors across the United States. Searches work by specialty, medical need, location and insurance plan.

*Does a person need to know which specialist to ask for?*
No. A request can name a type of doctor, or it can describe the medical issue.

*How is the location given?*
There are two accepted forms: a ZIP code, or a city and state.

*Is insurance information required?*
It is optional. Adding a carrier or a plan narrows the results, although the plugin does not guarantee coverage, and its listing says to confirm availability, network status and benefits with the provider and insurer.

*What can be done once a provider looks suitable?*
A user can open that provider's profile, see locations on a map, and call the practice directly. Booking an appointment is not something the plugin does.

*Which tools does the plugin include?*
The marketplace listing names two: `find_doctor` and `find_insurance_plan`.